A planner at a concert promoter asks Claude to crunch ticket numbers. From the environment where it runs code, Claude saves a spreadsheet to her claude.ai project and also writes a project document. The developer reviewing the company's screening log finds an entry for the spreadsheet alone.

The log matches the coverage of file checks, the Inference hooks feature (beta, Claude Enterprise) that sends an upload's details to an organization's AI security server for an `allow` or `deny`. A file check covers files, such as a spreadsheet, that Claude saves to a project from the environment where it runs code. That coverage doesn't include project documents that Claude writes there.

The developer's rules therefore have to handle files that Claude generated, not only ones that a person picked. He also shouldn't use the log as a full record of what Claude added to the project.